**Why users can widen an MCP allowlist**

If Claude Code users are able to extend an organization's list of permitted MCP servers from their own settings, the administrator has a "soft allowlist," meaning `allowedMcpServers` on its own. Blocking every server outside the approved list, while letting people pick from that list, takes a second setting. Adding `allowManagedMcpServersOnly: true` next to `allowedMcpServers` turns the setup into the pattern known as "approved catalog."